**Changing how agent team teammates appear in Claude Code**

Agent team teammates in Claude Code display in `in-process` mode by default, and the alternatives are `auto`, `tmux`, and `iterm2`. To use a different display mode for one session than the `teammateMode` setting specifies, pass the mode on the command line with `--teammate-mode`. The command `claude --teammate-mode auto`, for example, selects `auto` and takes priority over the setting for that session.